**Reading beyond accuracy in the tool evaluation report**

The sample report of the Claude Cookbook "Tool evaluation" notebook (Python, September 10, 2025, agent loop set to `claude-sonnet-4-6`) illustrates that correct answers can conceal an inefficient tool. Three tasks marked ✅ needed many calculator calls. The sphere surface-area task took 7 calls and 20.41s, the population standard deviation task took 10 calls and 28.69s, and the pH task took 16 calls and 38.37s. Tool-call counts and task durations therefore deserve attention next to the accuracy figure.